**Q: My `~/.claude/settings.json` is a symlink into my dotfiles repo. If Claude Code edits the real file in the repo, how is that treated?**

As a write to a protected path. When your user, project, or local settings file is itself a symbolic link, Claude Code protects the file it points to.

In the permission modes that route protected-path writes to the classifier (`auto`, and `plan` when the classifier reviews commands during planning), a write to this target file prompts you instead, even when an allow rule matches.

One exception applies. If the target's own path is also that of a settings file, such as `.claude/settings.json` in another folder, the write goes to the classifier as other protected-path writes do.